A moving company dusts off a spreadsheet add-on that once drafted inventory lists through the Claude API. It fails with `claude-3-5-sonnet-20240620`, so the developer tries the later `claude-3-5-sonnet-20241022`, then the older IDs left in the comments. Nothing responds.

All of them were retired in 2025. On Jul 21, 2025 it was Claude 2.0 (`claude-2.0`), Claude 2.1 (`claude-2.1`) and Claude Sonnet 3 (`claude-3-sonnet-20240229`). On Oct 28, 2025 both Claude Sonnet 3.5 IDs were retired together, so the later one gives no extra time.

Those dates covered the Claude API, Claude Platform on AWS, Claude Models on Google Cloud (Anthropic managed) and Microsoft Foundry. Amazon Bedrock and Claude Models on Google Cloud (Google managed) keep separate schedules.

The add-on needs a model that is still served, such as the current Sonnet, Claude Sonnet 5.6 (`claude-sonnet-5-6`).